**Does an error kill the agent's scripts too?**

*My dashboard marks everything as finished when `session.error` arrives. A teammate says scripts can survive that in sessions with async tools. Who's right?*

Your teammate is. In Claude Managed Agents (beta, header `managed-agents-2026-04-01`), many errors in a session with async tools stop the agent but leave its scripts open. While those scripts are open, the session stays `running` after the `session.error` event, and that's expected behavior. Your dashboard shouldn't treat the event as proof that everything ended. When you want the open scripts gone, interrupt the agent with a `user.interrupt` event. If the session is at `requires_action`, don't put that interrupt in the same request as a `user.message` event.